Teachers using a lesson-planning tool see a spinner while several agents draft quizzes and worksheets. The developer would prefer a banner that names the agent that is waiting for the teacher and counts its open requests.

Claude Managed Agents (beta, header `managed-agents-2026-04-01`) supplies that data on the primary thread, the session-level event stream. A subagent that waits on the client shows there as a `session.thread_status_idle` event:

```json
{
  "type": "session.thread_status_idle",
  "id": "sevt_01ABC...",
  "session_thread_id": "sthr_01DEF...",
  "agent_name": "code-reviewer",
  "stop_reason": {
    "type": "requires_action",
    "event_ids": ["sevt_01XYZ..."]
  }
}
```

The banner can take its label from `agent_name`, while `session_thread_id` identifies the agent's thread. A `stop_reason` of type `requires_action` means the agent is waiting on the client, and `event_ids` lists the pending events. This idle event can arrive before the tool-call events it lists, so the call details may follow a moment later.